**I'm new to this. My code assumes every Claude response has some text to print, even when Claude answers by calling one of my tools. Is that safe on Claude Opus 5.6?**

Don't build on that assumption. If the model delivers its answer through a tool in your application, your code has to handle responses that contain no text. This is one of the steps for migrating Messages API code to Claude Opus 5.6, and it isn't limited to older models: it applies whichever Opus or Sonnet model you start from. Look through your response handling for anything that requires text to be present, and test the no-text case in development before sending production traffic to `claude-opus-5-6`.